**Q:** New here. I'm building a support bot and can't tell whether `low`, `medium` or `high` effort matches it. Does `low` simply turn thinking off?

**A:** `low` minimizes thinking rather than switching it off. With adaptive thinking on supported Claude models such as Claude Sonnet 5.6, effort sets how readily Claude reasons before it answers:

- At `low`, Claude thinks as little as possible and skips thinking where speed matters most.
- At `medium`, it thinks a moderate amount and can skip thinking on routine questions.
- At `high`, it thinks on most requests that gain from reasoning, and it goes deep on complex ones.

A bot where response time dominates points toward `low`, while frequent complex troubleshooting points toward `high`. None of these levels guarantees a thinking block.